Staff at a regional logistics firm keep asking their IT administrator when Claude will be able to work through supplier websites for them. The firm is on an Enterprise plan, and she needs to know whether the decision is hers and where to make it.

The capability is Claude Cowork's built-in browser, which opens in the Claude desktop app when a task needs a website. On Enterprise plans it became available on August 26, 2026, the day Anthropic announced it, and admins could start turning it on for their organization that day.

She manages it in Organization settings → Cowork → Built-in browser. This differs from Pro, Max, Ultra, and Team plans, where Anthropic said the browser would roll out over the coming week and be on by default once it arrived.